**Q: Am I right that my chats and comments in the standalone Claude Design site will disappear when it closes? What about my projects and links?**

You're right. Anthropic announced on October 8, 2026 that the standalone site at claude.ai/design is being folded into Claude and stays open until December 14. Chats with Claude and comments on your projects stay in the standalone version and won't be available after it closes, so Anthropic advises saving them. Public links to standalone projects stop working at that point too. The projects themselves keep working in the standalone version until it closes, and Anthropic said at the time of the announcement that they needed nothing from users yet.